**Q: Bumped our GUI testing bot to Claude Sonnet 5.6 and every request now fails with a 400. The tool is `computer_20251124`. Would switching clouds help?**

It wouldn't. Claude Sonnet 5.6 and Claude Opus 5.6 return a 400 for the earlier computer use tools, and that includes Amazon Bedrock, which still accepts `computer_20251124` for Claude Sonnet 5.5 and Claude Opus 5.5.

The fix is the computer toolset:

```json
{"type": "computer_toolset_20260801"}
```

It takes no `name`, no display dimensions and no beta header. Your loop changes as well. The action now comes from each `tool_use` block's `name` instead of `input.action`, a turn often holds several calls, and each `tool_result` echoes `"toolset_name": "computer"`.